**Company Profile: Ramp as a Claude Code Customer**

**Business.** Ramp runs a financial operations platform that helps companies control spend and automate manual work. Merchant-level restrictions, automated approval workflows and streamlined expense processing are among the things its spend management solutions enable.

**Engineering reputation.** Anthropic's customer story credits Ramp with an engineering-first approach and a reputation for development velocity, with new features shipping almost every other day.

**Relationship with Anthropic.** Austin Ray, Senior Software Engineer at Ramp, said, "Our partnership with the Anthropic team has been exceptional." He added, "We have direct communication channels where our engineers can flag issues as they arise, and the response has consistently been swift and effective." Ray linked this support to trust in Claude Code, the AI coding assistant that Ramp adopted, and said it made expanding use of the tool easier.

**Reach beyond technical staff.** Claude Code gave Ramp employees a natural language interface to company data. According to Anthropic's story, non-technical staff in sales, risk, accounting, finance and recruiting could draw insights from that data directly, with no specialized coding knowledge required.

**Strategy.** Ramp aimed at more than faster individual engineers. It focused on optimizing the effectiveness of its AI tools by changing processes across the whole organization. The story describes the result as a virtuous cycle in which engineers and AI systems improve together and benefits compound over time.

**Outlook.** Ramp expected the division of labor to shift. It saw engineers spending more of their attention on high-level architecture, innovation and customer-centric problem solving, with AI taking on more of the implementation details.